get-to-know is a read-only skill in the Bondery plugin for Claude. It carries out deep research on one person before the user meets them, and it works from what Bondery, a personal relationship manager, holds. The research covers three things: what the person does, what the user has in common with them, and who both of them know.